**Troubleshooting: extra cache writes in a resumed turn**

*Symptom.* You use Resumable Messages (beta, Claude API and supported cloud platforms) together with prompt caching. You expected the resuming request, the one that continues a paused turn, to read the prompt from the cache, but its usage shows another cache write.

*What is normal.* Complete blocks up to a cache breakpoint count as cache writes or cache reads. The block left unfinished at the pause is treated differently: it counts toward `input_tokens`.

*Cause 1: the cache expired.* A long response can outlast a 5-minute cache. When that happens, the resuming request writes the prompt to the cache again. Check how long the paused response ran.

*Cause 2: the prompt grew too far.* The model's earlier output becomes part of what it sees on resumption, so the prompt gets longer. That growth can leave the last cache write outside the prompt caching lookback window, the range in which an earlier write can be found, and this causes another write. On some models, the same growth can also trigger long context pricing, so check for that when the cost rises more than expected.

*Cause 3: the request changed on Google managed.* On Claude Models on Google Cloud (Google managed), the order of a request's JSON fields can cause another cache write, and so can a change to `max_tokens`. In the SDKs, that setting is `maxTokens` in PHP, `.maxTokens()` in Java, and `MaxTokens` in C# and Go. Compare the original and resuming requests for a different field order or a different value.